Kofi, a school administrator, opens an AI chat several times a day. He asks it to shorten a letter to parents, then to sort a list of room bookings, and it does each job reliably. His deputy works the same way. Kofi is curious whether this pattern has a name and whether anything lies beyond it.

The Claude Academy course "Building Effective Human Agent Teams (Beta)" calls this single-player mode and describes it as the way most people use AI: they ask it to help complete tasks, and it acts as a trusty assistant. The course contrasts that with multiplayer AI, which looks more like building a human-agent team. Because Kofi's school already uses AI in single-player mode, he fits the audience for the beta course, which is team leads and innovators who want to make the jump.